A technical writer who likes very narrow columns tried to make Claude Code wrap its answers at 30 characters. He set the value, yet Claude's paragraphs still stretched to the edge of his terminal.

The setting he used, `maxProseWidth`, caps how wide prose in Claude's responses runs. It takes a number of terminal columns that must be a whole number with a minimum of `40`. Claude Code ignores any other value, so his `30` was ignored, and a fraction such as `72.5` would be too. The key is unset by default, in which case prose wraps at the terminal edge.

A valid value looks like this:

```json
{
  "maxProseWidth": 80
}
```

The narrowest he can choose is `40`. He should also check his version, since the key requires Claude Code v2.1.282 or later. It can go in any settings file.